**Design note: classifying refused settings in a Claude Tag provisioning service**

*Context.* Our service sets up Slack channels and updates their settings through the Claude Tag API (beta, Claude Enterprise organizations only). Two settings can be refused with `400` for reasons specific to the channel: `reply_mode`, which governs how Claude participates, and `environment_id`, which governs where sessions run. The `error_code` depends on both the setting and whether the request also set the channel up.

| Refused setting | Request also set the channel up | Request did not |
| --- | --- | --- |
| Reply mode | `slack_channel_set_up_settings_refused` | No `error_code` |
| Environment, because of a restricted pool | `slack_channel_set_up_settings_refused` | `runner_pool_restricted` |

*Decision 1: treat `error_code` as optional.* An update with a refused reply mode returns `400` without the code. The handler must not assume that it is present.

*Decision 2: route pool refusals to a person.* A restricted pool is a self-hosted runner pool open to only some members. The API returns `runner_pool_restricted` when a request puts a channel or workspace on such a pool, and also when it changes or clears the environment of one already there. Retrying the same request does not address the cause, because an organization owner makes these moves in claude.ai. The service opens a ticket for an owner.

*Decision 3: don't infer the cause from the setup code.* `slack_channel_set_up_settings_refused` covers both rows of the table, so the code alone cannot separate a refused reply mode from a restricted pool. The service logs the `settings` object that it sent beside the response, so an operator can see which values were involved.